A video compositor layering speakers over product footage needs the cutout shape for each frame, and his code must cope with frames that have none. When alpha channel mode is enabled in the Zoom Windows Meeting SDK, the frame type `YUVRawDataI420` exposes a background-removal mask through `GetAlphaBuffer()` and its length through `GetAlphaBufferLen()`. The mask is available only while the mode is enabled, so the Zoom plugin's raw video capture guide checks both values:

```cpp
void onRawDataFrameReceived(YUVRawDataI420* data) override {
    char* alphaBuffer = data->GetAlphaBuffer();
    unsigned int alphaLen = data->GetAlphaBufferLen();
    
    if (alphaBuffer != nullptr && alphaLen > 0) {
        ProcessWithAlphaMask(data, alphaBuffer, alphaLen);
    } else {
        ProcessNormalFrame(data);
    }
}
```

A null buffer or a zero length means alpha mode is off or the mask is unavailable, and the frame is then handled as ordinary video.